**I force a specific tool on some turns and let Claude choose on others. What does that do to prompt caching, and can I limit the damage?**

Each change to `tool_choice` invalidates the messages cache in the Claude API. Two other changes have the same effect: changing `disable_parallel_tool_use`, and toggling whether images are present in the request. The cache hierarchy runs `tools` → `system` → `messages`, and invalidation flows only forward, so these three changes hit the last level and leave the tools and system caches alone.

If your design really needs `tool_choice` to vary mid-conversation, consider placing your `cache_control` breakpoints (the markers that end a cached prefix) before the point where the variation happens.